`discovery` is the default JWKS source for a federation issuer in Workload Identity Federation for the Claude API. The JWKS source tells Anthropic how to get the public keys that verify JWT signatures. `discovery` suits any provider that serves `/.well-known/openid-configuration` at its issuer URL, and `explicit_url` is the alternative that points directly at a JWKS endpoint. Whichever issuer or JWKS URL Anthropic fetches must use `https`, port 443, and a public DNS hostname resolving to public IP addresses. IP literals are not accepted.